A `memory_store`, as the Anthropic Terraform provider's documentation for the `anthropic_beta_memory_store` data source defines it, is a named container for agent memories. Each store is scoped to a workspace. A store is attached to a session through `resources[]`, and attaching it mounts the store as a directory that the agent can both read and write.